**Telling pasted text from typed text in Claude Code**

Claude receives a signal in Claude Code about which parts of a submitted prompt came from elsewhere and which the user typed. That signal can be missing in some cases, one being the first session after an install, when a paste may arrive with no mark on it. Where the marking does occur, it applies to the content behind each `[Pasted text #N]` placeholder, which is the short stand-in that replaces a large paste in the input box.